**Contribution metrics in Claude Code analytics and ZDR**

Contribution metrics in Claude Code analytics are not available to organizations with zero data retention (ZDR). The reason matches the one that stops these organizations from linking the Claude GitHub App: Anthropic would need to store the organization's GitHub connection, and ZDR does not permit that storage.